After moving to his company account, a product manager named Samir finds that the apps he had linked to Claude no longer respond, and a connector he had added himself is missing. His conversations and projects came across fine, so he suspects a bug.

This is expected behavior. When a personal Claude account moves into a Claude Enterprise organization through a domain claim, connected-app authorizations are revoked, whether the member brings history along or starts fresh. Nothing reconnects automatically.

Samir fixes it from the new organization account. He reconnects each app there and re-adds any custom connectors he relied on. Both steps are subject to the organization's policy, so what he can reconnect or add depends on what his company allows. If something isn't available, the admin or help channel named in the claim notice is where to ask.